Hermoso Social Scheduler, a plugin in the Claude marketplace, publishes and schedules a user's own posts on ten networks: Facebook, Instagram, Threads, X, LinkedIn, Pinterest, Bluesky, Telegram, YouTube and TikTok. In each case the destination is an account that belongs to the user and that the user has connected.